High confidence, in the scoring methodology of Tribe AI's Brand Voice plugin for Claude Cowork, marks a section of generated brand guidelines as well-supported and actionable. A section earns it by meeting at least 3 of five criteria: it has 3+ corroborating sources, explicit guidance appears in at least one AUTHORITATIVE source, it is consistent across document and conversation analysis, it gives specific, actionable instructions and not just vague principles, and it has no unresolved conflicts. The methodology's example is the voice attribute "Confident but not arrogant," found in the official style guide, demonstrated in email templates and matching patterns in top performer calls.